One result of a FHIR search is packaged with its URL, its content and a search mode. The URL goes in `fullUrl`, the content goes in `resource`, and the mode is written `"search": {"mode": "match"}`. Objects of this form make up the `entry` array of the search Bundle, the response resource described in the pagination reference of the `fhir-developer` skill in Anthropic's Claude for Healthcare plugin. Its Python example builds the items from a list of patients called `results`:

```python
"entry": [
    {"fullUrl": f"{base_url}/{p['id']}", "resource": p, "search": {"mode": "match"}}
    for p in results
]
```